**Q: I'm new to Wonder, the design plugin for Claude, and I'm trying to get my bearings. Which of its tools deal with files and artboards?**

Wonder's listing in the Claude marketplace names the tools that the plugin gives Claude for working on its design canvas. Three of them concern files: `list_files`, `open_file` and `close_file`. A fourth, `finish_session`, concerns the session. Artboards have three tools of their own: `create_artboard`, `get_artboards` and `finish_artboard`. Two of these names begin with "finish", so keep them apart: `finish_artboard` is named for an artboard and `finish_session` is named for the session. The listing gives the tool names only, without parameters or descriptions.